Because data in Claude's server-side sandbox containers is retained for up to 30 days, the feature that runs code in them does not qualify for zero data retention. The same feature is also not eligible for HIPAA. Both data handling statuses apply to the Messages API endpoint, `/v1/messages`, when a request includes the code execution tool, which appears in the tool definition with the name `code_execution`.